**What's actually in a Claude Enterprise smart report?**

A smart report in Claude Enterprise is built from a sample of one team's transcripts, which Claude groups into workstreams. From there the report shows the spend for each workstream, the deliverables the team produced, and the most common points of friction. Anthropic's examples of friction are a missing connector and a failed tool call. An admin reading a report can therefore see where the money went, what came out of the work, and which obstacles the team ran into most often during the chosen date range.